**Getting the original files of a skill back**

To recover a skill or plugin exactly as it was written, the user needs a copy of their own, because the files stored in the app stay altered. If the user uploads that copy during a period when the administrator has scanning turned off, Claude Desktop on third-party (3P) stores it without modifying any characters. Disabling skill scanning is not enough on its own, since it doesn't undo the character changes that an earlier scan made.